**`tenant_id`, `vault_uri`, and `key_name` for Azure keys**

`tenant_id` is the vault's tenant ID, `vault_uri` is the vault URI, and `key_name` is the key name. With `"type": "azure"`, these fields make up the `provider_config` that registers an Azure Key Vault key as a customer-managed encryption key (CMEK) through the Claude Platform Admin API. The Python SDK call requires an access token with the `org:admin` scope.

```python
client = anthropic.Anthropic()

external_key = client.organization.external_keys.create(
    display_name="<friendly-name>",
    geo="us",
    provider_config={
        "type": "azure",
        "vault_uri": "https://<your-vault-name>.vault.azure.net/",
        "key_name": "<your-key-name>",
        "tenant_id": "<your-tenant-id>",
    },
)
```